Claude Fable 5.2's visibility gaps in tool-heavy work appear at two points in a turn. At the start, the model might issue its first tool call without stating what it is about to do. In the middle, it sometimes writes few progress updates across a long run of tool calls. One prompt addition covers each gap: ask for an opening line, and ask for regular updates. Neither behavior happens on every turn.